The data-context-extractor skill in Anthropic's Data Analyst plugin (anthropics/knowledge-work-plugins) works in two modes. Bootstrap Mode builds a new data analysis skill from scratch: it discovers schemas, asks key questions and generates an initial skill with reference files. Iteration Mode improves a skill that already exists, by loading it, asking targeted questions and appending or updating domain-specific reference files.